A fiction-writing tool occasionally has a request refused by the Claude model it asked for, and a fallback model takes that turn. The developer wonders whether to keep a second history for the fallback, so the two models' reasoning never mixes.

One history is right. Under preserved thinking, available on models such as Claude Fable 5.1, each model reads only some other models' thinking blocks, the reasoning sent back from earlier turns. After a refusal, none of the permitted fallback models can read the refusing model's thinking, so the fallback model writes its answer without it. An unreadable block causes no error; the API drops it for that request.

Once the conversation returns to the model you originally requested, Claude reads the thinking of both models. Keep sending the whole conversation. A turn holding a `fallback` block has its own rule on which blocks to leave out.